**Pairing session: what goes in the assistant message after a tool call**

Two developers were extending a Python agent that calls Claude Opus 5.6 (`claude-opus-5-6`) through the Claude API with adaptive thinking, the mode in which Claude determines when and how much to think. The newer one had written this:

```python
kept = [block for block in response.content if block.type == "tool_use"]
```

"I only need the tool call in the history," she said.

Her colleague disagreed. During tool use the API requires the `thinking` blocks of the last assistant message, he explained, and her filter threw them away. Sending all of `response.content` unchanged keeps them. They rewrote the step, with `user_message`, `tools` and their own `run_tool` function defined earlier:

```python
tool_results = [
    {"type": "tool_result", "tool_use_id": block.id, "content": run_tool(block)}
    for block in response.content
    if block.type == "tool_use"
]

continuation = client.messages.create(
    model="claude-opus-5-6",
    max_tokens=16000,
    thinking={"type": "adaptive", "display": "summarized"},
    tools=tools,
    messages=[
        user_message,
        {"role": "assistant", "content": response.content},
        {"role": "user", "content": tool_results},
    ],
)
```

The `tool_use` filter now builds results only, and the follow-up call reuses the first call's `model`, `max_tokens`, `thinking` and `tools`.

She asked what happens when a response has no `thinking` block. The same code handles it, he said, because it returns whatever arrived. Adaptive thinking can skip thinking on a request that doesn't need it. Forced tool use is another cause: adaptive thinking accepts it, except on the models that Anthropic lists under "Forcing tool use", and where it is accepted the forced call skips thinking, so the response begins with the tool call. They agreed to check that list before forcing a tool on any model.